An icon drawn to sit on a dark background is labelled `"dark"` in the Model Context Protocol (MCP), and one drawn for a light background is labelled `"light"`; the value names the background it suits. An icon with neither label should be taken by the client as suitable for any theme. The 2026-07-28 schema stores this label in the optional `theme` field of `Icon`.

```json
{
  "src": "https://example.com/icon-dark.png",
  "theme": "dark"
}
```